No token-exchange or refresh code is needed when a CI job calls the Anthropic Admin API with workload identity federation: the SDK or `ant` CLI handles both, and the client is built without arguments. The environment supplies the details. The JWT comes from `ANTHROPIC_IDENTITY_TOKEN_FILE` (a path) or `ANTHROPIC_IDENTITY_TOKEN`, the organization UUID from `ANTHROPIC_ORGANIZATION_ID`, and the `org:admin` rule's `fdrl_...` ID from `ANTHROPIC_FEDERATION_RULE_ID`. The `svac_...` ID of the service account that the rule targets may go in `ANTHROPIC_SERVICE_ACCOUNT_ID`, which is optional.

```bash
export ANTHROPIC_IDENTITY_TOKEN_FILE=/path/to/jwt
export ANTHROPIC_ORGANIZATION_ID=<org-uuid>
export ANTHROPIC_FEDERATION_RULE_ID=fdrl_...
```